**The `/brainstorm` example in the Product Management plugin README**

The README of Anthropic's Product Management plugin illustrates `/brainstorm` with this prompt:

```
You: /brainstorm Should we add AI-powered search to our product?
```

In the illustration, the reply does not accept the proposed solution at once. It asks, "Before we jump to AI search — what problem are your users hitting with search today?" The workflow then generates 5 distinct approaches, ranging from better taxonomy to AI search to guided navigation, challenges assumptions, and suggests the cheapest experiment to test the riskiest one.